**Q: I've shipped a few iOS apps, and for a branded Zoom meeting screen I'd guess you begin by matching the stock interface and customize only parts of it. Does the Zoom plugin's guidance agree?**

Yes, that matches the branded custom in-meeting experience scenario in the iOS Meeting SDK skill of the partner-built Zoom plugin for Claude, part of Anthropic's knowledge-work-plugins repository. The app starts from a default UI parity baseline, meaning it first matches the default meeting UI. It then adds custom UI modules for selected controls and views. The scenario includes one more element that your plan should account for: the app maintains a fallback path for cases when advanced features regress after an SDK update.